At a regional internet provider, a Go developer is wiring a support assistant to a remote tool server. He has turned all of its tools off by default and wants to switch a single one back on. His first attempt, a slice of tool names, does not compile.

He is using the MCP connector, the beta Claude API feature for calling an MCP server's tools. In the Anthropic Go SDK, per-tool settings live in `BetaMCPToolsetParam.Configs`, which is a map: `map[string]anthropic.BetaMCPToolConfigParam`. Each key is the name of an MCP tool, and each value holds that tool's setting.

```go
Configs: map[string]anthropic.BetaMCPToolConfigParam{
    "search_tickets": {Enabled: anthropic.Bool(true)},
},
```

That entry enables `search_tickets`. Paired with `DefaultConfig: anthropic.BetaMCPToolDefaultConfigParam{Enabled: anthropic.Bool(false)}`, it forms an allowlist. The toolset travels on `client.Beta.Messages.New` with a matching `MCPServers` entry and `anthropic.AnthropicBetaMCPClient2025_11_20` in `Betas`.